"Notes on confidentiality" is the last section of the `matter.md` template used by the matter-workspace skill in the privacy-legal plugin, from Anthropic's claude-for-legal repository. A matter's confidentiality level is standard, heightened or clean-team. The section's placeholder reads:

```markdown
## Notes on confidentiality

[If heightened or clean-team, describe why. Who may see matter files. Whether cross-matter context is permissible even if globally on.]
```

Cross-matter context means reading files from other matters' folders, which a practice-wide flag controls.